**Q: I enabled the Claude memory tool to keep my context window small during a long run, and the token count still climbs. What am I doing wrong?**

Probably nothing: the Claude API memory tool (`memory_20250818`) is not what shrinks the current context. In the Claude Cookbook's context engineering demo, Session 1 had memory enabled and still jumped from 3,296 to 168,218 tokens after four file reads. It finished after 8 turns with a peak and final context of 171,935 tokens and 0 context events. Memory writes notes to persistent external storage, so its benefit appears in a later session that reads them. For the window you're in now, use compaction, which distills the context into a summary, or tool-result clearing, which drops old, re-fetchable results while keeping the record that the call happened.